For $20 per seat per month with annual billing, before applicable tax, a group of 2 to 150 people can give every member Claude Code, Anthropic's coding product. The group manages its own seats through self-serve seat management and shares up to $500 per month in pooled API credits. This offering is the Claude Team plan, as shown on the Claude Code product page. Anthropic notes that usage limits apply and that it may change prices and plans at its discretion.